**Did I approve this twice? In Claude Managed Agents I sent one confirmation for a subagent's tool call, yet I see two confirmation events with different IDs.**

If one of them is on the primary thread and the other on the subagent's thread, you are probably looking at two copies of one response. In a multiagent session (beta, header `managed-agents-2026-04-01`), a `user.tool_confirmation` or `user.custom_tool_result` can appear on the primary thread, which is the session-level event stream, and also on the subagent's own session thread, with different `id` values. That makes `id` the wrong field to compare. Check `type` together with `tool_use_id` for a confirmation, or `type` together with `custom_tool_use_id` for a custom tool result. When both fields agree, the two events are copies of the same response.